The work secret in the openshell-policy quickstart (Anthropic's claude-quickstarts repository) is decoded by the sandbox host, which picks the session token out of it. Two cautions come with this step in the architecture document's list of open points. The secret's format is not documented, and an organization that issues no per-session secret gets every work item refused.